**The two halves of a hybrid RAG search**

Semantic search and lexical search each have a defined job inside a hybrid search for a RAG (retrieval-augmented generation) pipeline. Semantic search relies on embeddings and a vector database to find content that is conceptually related to the user's question. Lexical search relies on classic text search to find exact term matches. Claude Academy's course "Building with the Claude API" runs both on the same question and merges what they return.